**Top-model quality at mostly small-model prices for a research pipeline?**

*My multistep research pipeline on the Claude API is mostly routine steps, but a bad plan at the start ruins everything. Running the strongest model throughout feels wasteful.*

That shape of work suits the advisor tool (beta, header `advisor-tool-2026-03-01`). A faster, cheaper executor model handles the task and consults a higher-intelligence advisor model for strategy. It targets long-horizon agentic workloads, such as multistep research pipelines, coding agents and computer use, where most turns are mechanical but an excellent plan is crucial. Quality lands close to what the advisor would reach alone, while the bulk of tokens is generated at the executor's rates. One caveat: the closer the executor's own capability is to the advisor's, the smaller the benefit.